Some organizations see understated connector numbers no matter which day they query in the Claude Enterprise Analytics API. Customer-managed encryption keys are one cause, and certain other data-handling restrictions have the same effect. The Anthropic account team can tell you whether a restriction is in place. Three fields are affected: `distinct_user_count` and `unclassified_call_count` for each connector in connector usage, and `distinct_connectors_used_count` in user activity.